`citations.enabled` must be set to true on each document block for which the Claude API should return citations, the references that connect Claude's claims to supporting passages. In a Python request the field looks like this:

```python
"citations": {"enabled": True}
```

Two limits apply. First, the setting is all or nothing within a request: documents with citations enabled can't be mixed with documents that don't have them enabled. Second, Claude can cite text but not images.